The Claude Tag pairing, which connects Slack to a Claude organization so people can tag Claude in their channels, has a limit of one. A Slack workspace, or an Enterprise Grid, pairs with a single Claude organization at a time. A company with multiple Claude organizations should determine which one holds the pairing before it connects.